**Q: I've seen two ways to get a project's tasks in Asana, one under the project path and one under the tasks path. They return the same rows, don't they?**

They do. The asana-api skill's endpoint reference in anthropics/claude-tag-plugins states that `GET /projects/{project_gid}/tasks` returns the same rows as `GET /tasks?project=` in the Asana REST API. The project-path version is offset-paginated, so a long list arrives in pages. A third call under the project path returns something different: `GET /projects/{project_gid}/project_statuses` gives the status updates posted on a project, not its tasks.